An engineering manager is about to run several agents on one codebase and has to decide whether one should direct the rest or whether they should work mostly alone.

That decision is the third setup question in the interactive mode of the multi-agent-swarm plugin's launch command, which the command-development skill in Anthropic's plugin-dev plugin presents as a real-world Claude Code example. The command tells Claude to ask it with AskUserQuestion, the tool for multiple-choice questions:

```markdown
Question: "How should agents coordinate?"
Header: "Coordination"
Options:
  - Team Leader (One agent coordinates others)
  - Collaborative (Agents coordinate as peers)
  - Autonomous (Independent work, minimal coordination)
```

If the manager wants a single agent directing the others, Team Leader is the match. Collaborative has the agents coordinate as peers. Autonomous means independent work with minimal coordination. The question comes after the ones on agent count and task setup.